An entry with the status `descriptive` is skipped in the Compliance API's daily Security posture check, while an entry whose time, state, and status all agree with the stored activity needs no action. A sample run shows both. Nothing stored, `descriptive`, and a `null` `attestation` send `allowed_invite_domains` to rule S4, which sets it aside. A stored `attested` activity with `accepted_risk`, met by `failed_check_accepted_risk`, `in_force`, and an `attested_at` equal to its `created_at`, gives `directory_sync_enabled` the verdict Match under decision-table row 1.